One organization can't hold both settings, so a team on Claude Platform on AWS should check the organization's state and not only its contracts. Having signed a Business Associate Agreement (BAA) with Anthropic is not, by itself, an obstacle on this platform, though a BAA paired with Legacy Zero Data Retention means starting in a new organization. The actual blocker is HIPAA readiness: any organization that has it turned on is shut out of the Enterprise Frontier Safeguards (EFS) beta.